Some of what Claude learns during a Claude Code session carries over to later sessions even though the developer never wrote it down. Claude records these learnings on its own as it goes about its work, with no authoring required from the user. The name of this Claude Code capability, which Claude builds up while working, is auto memory.